**Q: Mechanically, how does a StockPilot notification get sent? Can I just echo a line into a file?**

Sending means appending to a file, but a raw `echo` is the wrong tool. The notify-templates skill in the StockPilot workshop (anthropics/cwc-workshops) has Claude append directly to `/mnt/user/sinks/outbox.jsonl` via Bash. The file is JSONL, one JSON object per line, and the skill's example uses the fields "channel", "sku" and "message":

```bash
python -c 'import json; print(json.dumps({"channel": "ops", "sku": "SKU-0012", "message": "..."}))' \
  >> /mnt/user/sinks/outbox.jsonl
```

Python's `json.dumps` escapes any newlines inside the message, keeping each object on its own line. The skill warns that a raw `echo` would break the JSONL.